A platform engineer at a logistics company keeps her team's infrastructure in code and wants a folder of written instructions for Claude handled the same way, reviewed and applied like everything else.

The Anthropic Terraform provider, which manages an Anthropic organization and Claude Managed Agents resources as code, has a resource for this: `anthropic_skill`. It manages a Claude skill, which is a directory of files with a `SKILL.md` at its root. The provider is in public beta, so breaking changes may require updates to her configuration. `terraform init` installs it from the Terraform Registry for any configuration that uses `source = "anthropics/anthropic"`, the only official source address.

```terraform
resource "anthropic_skill" "example_skill" {
  file {
    path    = "sql-style/SKILL.md"
    content = <<-EOT
      ---
      name: sql-style
      description: Write SQL that follows the team's house style.
      ---

      Lowercase keywords, one clause per line, CTEs over nested subqueries.
    EOT
  }
}
```